A vendor sells a fleet maintenance agent that reads sensor data and decides, based on each reading, which check to run next. One customer runs on AWS, another on Google Cloud, a third on Microsoft's platform. The developer asks whether Claude's reasoning after each reading carries over everywhere.

The feature involved is interleaved thinking, Claude's thinking between tool calls. Its availability is stable on the Claude API, Amazon Bedrock, Amazon Bedrock (bedrock-runtime), Claude Platform on AWS, Claude Models on Google Cloud in both Anthropic managed and Google managed forms, and Microsoft Foundry. One note applies on all of them: Claude Opus 4.5 and Claude Haiku 4.5 interleave only with the deprecated extended thinking and the `interleaved-thinking-2025-05-14` beta.